The `/model` picker in Claude Code gained gateway model discovery in version 2.1.126. When `ANTHROPIC_BASE_URL` points at an Anthropic-compatible gateway, the picker lists models from that gateway's `/v1/models` endpoint. Discovery ran automatically in versions 2.1.126–2.1.128. Version 2.1.129 made it opt-in, controlled by an environment variable:

```bash
CLAUDE_CODE_ENABLE_GATEWAY_MODEL_DISCOVERY=1
```